**Q: I thought plugin skills in Claude Cowork were fixed. I spent a session correcting /recruiting-pipeline to fit how we hire. Do I have to repeat that every time?**

They aren't fixed. A plugin skill in Claude Cowork is a starting point, and you have two ways to keep your work: customize the existing skill with your own practices and expertise, or save what you did in the task as a skill of your own. A prompt like this covers either route:

```
Make what we've done in this task so far into a skill, or edit the /recruiting-pipeline skill with my feedback.
```

It takes a few minutes of conversation, and from then on the skill runs with your standards. `/recruiting-pipeline` comes from the Human Resources plugin.